FDA-Clinical-Protocol-Template.md is an asset of the clinical-trial-protocol skill in Anthropic's anthropics/healthcare GitHub repository. It is a suggested format for Phase 2 and 3 trials funded by the National Institutes of Health (NIH) and run under an Investigational New Drug (IND) or Investigational Device Exemption (IDE) application. Section 10.1.2, Study Discontinuation and Closure, asks authors to list possible reasons for terminating or temporarily suspending the study. Its examples are a principal investigator (PI) decision, a sponsor/funder decision, regulatory or other oversight bodies, review of serious, unexpected and related adverse events, noncompliance, and futility.